A method name that was correct in one version of the Zoom Contact Center SDK may differ in another, because SDK and API names can drift by version. Two moments call for a check. Before a release, current names should be validated against the docs or raw docs, and before an upgrade, the release notes should be read again for renamed or deprecated methods. Both cautions come from the Contact Center iOS 5-Minute Preflight Runbook in the partner-built Zoom plugin for Claude.